**Refusal fallback middleware: non-streaming results**

On non-streaming Create a Message calls, the Claude SDKs' beta refusal fallback middleware retries every refusal, whether or not it has a credit token. The message you receive begins with one `fallback` block for each handover between models, and its `usage` is that of the last request. If the fallback list runs out, you get the last refusal unchanged. PHP differs: it adds a `fallback` block only for a retry that carried a token, and in that case it also fills `usage.iterations`.